# How to page through every tunnel on the deprecated Admin API endpoint

These steps collect a full list of MCP tunnels from `GET /v1/organizations/tunnels`, the Anthropic Admin API's List Tunnels endpoint. The endpoint is deprecated and will be removed after a migration window; new integrations should call `/v1/tunnels` on the Claude API instead.

1. **Pick a page size.** The optional `limit` query parameter caps how many tunnels come back in one page. It accepts 1 through 1000, and it is 20 when omitted.
2. **Request the first page.** Send no `page` parameter.
3. **Read the two response fields.** Take the tunnels from `data`, the array of `BetaOrganizationTunnel` objects, and then look at `next_page`, which holds a string or `null`.
4. **Follow the cursor.** When `next_page` is a string, send it as the `page` query parameter of the next request. The cursor is opaque, meaning that the client passes it back unchanged instead of interpreting or constructing it.
5. **Stop at `null`.** A `next_page` of `null` means that no more results remain.

A follow-up request with 100 tunnels per page looks like this:

```bash
curl -G https://api.anthropic.com/v1/organizations/tunnels \
    --data-urlencode 'limit=100' \
    --data-urlencode 'page=page_MjAyNS0wNS0xNFQwMDowMDowMFo=' \
    -H 'anthropic-version: 2026-10-21' \
    -H 'anthropic-beta: mcp-tunnels-2026-05-19' \
    -H "Authorization: Bearer $ANTHROPIC_API_KEY"
```

Because the endpoint orders tunnels from newest to oldest by creation time, across the caller's organization, the first page holds the latest tunnels and later pages reach further back.